The "Open questions" list in the bootstrap threat model for `canary.c` included four items about how the program is wrapped, run and distributed. In the sample run of the Claude Cookbook vulnerability detection agent (April 22, 2026; Python Claude Agent SDK with `claude-opus-4-7`), the draft asked whether a wrapper validates the file first, which could neutralize the memory bugs. It asked whether crashes are monitored and whether the `A`/`B`/`C` file formats are specified anywhere. It also asked if the binary is a test fixture or shipped to customers, which affects remediation priority and the disclosure path.